**The empty object `{}` as a hook return value**

In the Claude Agent SDK, `{}` is what a hook callback returns when it has no opinion. Returning nothing is different: a code path with no `return` counts as a failed callback. If the matcher sets `onFailure: "block"` (`on_failure="block"` in Python), that path blocks the action. The option requires TypeScript Agent SDK v0.3.317 or later, or Python Agent SDK v0.2.177 or later.

```python
async def check_policy(input_data, tool_use_id, context):
    if input_data["hook_event_name"] != "PreToolUse":
        return {}
    # ... policy checks that may return a decision ...
    return {}  # no opinion
```